**Q: We run two Slack workspaces. With the build-connector skill on Zapier, can Claude target either one per call without us switching the default account back and forth?**

Yes, that is how the build-connector skill in Anthropic's small-business plugin handles it. When an owner has multiple accounts for the same app, such as two Slack workspaces or a personal and a work Gmail, the skill doesn't contest which one is the default. It passes the specific `connection_id` of the wanted account on each `execute_zapier_read_action` or `execute_zapier_write_action` call. Connection IDs can be found with `list_zapier_connections`. Zapier still requires the app to have a default connection before any of its actions can run.